**A colleague says a "stability clause" in the final check of a Claude cost search is overkill. Has one ever caught anything?**

Yes. A stability clause is a condition, registered before the final confirm runs, on how consistent the winning configuration's scores must be. In a measured migration on a frontier-hard eval, the winner of the model and effort search scored 11 of 20 when it was selected. Three fresh runs of the identical configuration then scored 11, 6 and 11 out of 20. That spread failed the clause. The cost cut still held and mean quality was comparable to the baseline within noise, but the verdict had to say that the new setup was noisier, and the headline figure had to come from the confirm runs.